# What a Claude Data Export Contains

A data export is the copy of account data that Claude provides on request. For individual users on Free, Pro, Max, and Ultra plans, its core is conversation data, the account's user data, and any voice recordings shared with Anthropic. Saved monthly recaps are included too, with some exceptions. On Pro, Max, and Ultra, the export adds Claude Duet chats, working notes, and scheduled tasks, though not the user's files. Two other omissions apply across these plans: the original files a user uploaded, and, so far, the saved Personal Finance dashboard.

Artifacts appear as a list of links rather than as content. Alongside each link, the list can carry details such as title, description, type, dates, view counts, and the number of people the artifact is shared with. What sits inside an artifact stays out: its text, files, saved data, comments, earlier versions, and any files uploaded to it. Saved data is in transition. Anthropic is removing artifacts' saved data from exports, and an export may still contain it until that change reaches the account.

The export also records a user's Claude profile and related activity. It lists the artifacts the user added, or asked to add, to their profile or to Explore. It includes the user's hearts as well. Each heart shows when the user gave it, and the artifact's link accompanies the entry only if that artifact is still public.